**Where orchestration is configured for a Managed Agents agent in Terraform**

Orchestration across several agents has two forms in the Anthropic Terraform provider's schema for a Claude Managed Agents agent. One lists the agents that a coordinator can spawn as session threads and is called `coordinator`. The other controls advisor consultation, spawning of session threads and workflow runs, and is called `multiagent_20261001`. Both blocks are optional, and both are nested in the `multiagent` attribute of the `anthropic_beta_agent` resource.

```terraform
multiagent = { coordinator = { agents = [{ self = {} }] } }
```